**I assume the moment my detach request returns, new safeguards data stops going to our bucket. Correct?**

No. A detach through the Claude Admin API doesn't take effect right away, just like an attach. When you set a workspace's `inference_data_privacy.safeguards_storage` to type `internal`, the workspace comes off Enterprise Frontier Safeguards (EFS, in beta). Only once the change has taken effect does its new Sealed Safety Data go to Anthropic-managed storage instead of your customer-owned bucket.

There is one exception to that destination: a workspace that returns to Legacy Zero Data Retention (ZDR) doesn't follow the Anthropic-managed route. Keep your bucket, and Anthropic's access to it, while it drains after the last detach.